Thirty seconds is the default time limit for `UserPromptSubmit` hooks in the Python Agent SDK (`claude-agent-sdk`), far shorter than the 600 seconds that most other hook events get. These per-event defaults apply when no value is given. To set your own limit, pass a number of seconds in the `timeout` field of `HookMatcher`.

```python
async def check_prompt(
    input: HookInput, tool_use_id: str | None, context: HookContext
) -> HookJSONOutput:
    ...

prompt_matcher = HookMatcher(hooks=[check_prompt], timeout=90)
```